# Review exercises: Claude Agent SDK for TypeScript, versions 0.2.79 to 0.2.89

Each exercise describes a need. Name the feature and the release before reading the answer.

**1.** A history viewer must show what each subagent said during a past session, with system messages visible in the main history.

*Answer:* Version 0.2.89 covered both parts. `listSubagents()` and `getSubagentMessages()` fetch subagent conversation history from sessions, and the `includeSystemMessages` option makes `getSessionMessages()` return system messages as well.

**2.** A developer edits a plugin and wants the host application's command menu and agent list brought up to date.

*Answer:* Call `reloadPlugins()`, which arrived in 0.2.85. The plugins are reloaded, and the caller receives refreshed commands, agents and MCP server status. MCP is the Model Context Protocol.

**3.** A host wants to switch on an MCP channel from its own code.

*Answer:* Version 0.2.84 supported SDK-driven MCP channel activation with two additions, the `enableChannel()` method and a `capabilities` field on `McpServerStatus`.

**4.** A hook that runs when a session ends has to recognize the case in which a resume caused the ending.

*Answer:* Compare the exit reason with `'resume'`, a value that the `ExitReason` type gained in 0.2.79 for distinguishing resume-triggered session ends in hooks.

**5.** An application uses all of the features above. What is the lowest version that contains them?

*Answer:* 0.2.89, because the subagent history functions and `includeSystemMessages` are the latest additions among the four.